**Q: Our MCP tunnel lives in its own workspace, not the org's default one. Does the Helm setup need anything different?**

Two additions apply when you use programmatic access with the Anthropic Helm chart for MCP tunnels (research preview on Claude Platform). First, add the service account of your Workload Identity Federation rule to that workspace. The Tunnels API authorizes requests against the service account's workspace memberships, so the membership is what grants access.

Second, name the workspace in `values.yaml`:

```yaml
api:
  wif:
    federationRuleId: "fdrl_..."
    organizationId: "00000000-0000-0000-0000-000000000000"
    workspaceId: "wrkspc_..."
```

The `api.wif.workspaceId` key is for tunnels in a non-default workspace where the rule's service account is a member.